Developers who write their own tools for the Claude API can attach sample inputs to them. The picture is narrower for Anthropic-schema client tools, meaning client tools declared with a date-versioned `type`: only some of them accept samples. Before adding samples to such a tool, check the Tool definition properties table in the Claude tool reference, which has a row showing which kinds of tools take the `input_examples` field.